A research software developer reading through Anthropic's Clinical Trial Forecast skill wants to know what the editing step hands back, and whether it comes with notes on the changes made. The copy-editing prompt, `clinical-trial-forecast/prompts/copyedit_section.md` in the anthropics/life-sciences repository, ends with the answer:

```
Return `section_markdown` only (markdown, starting with the same heading as the input).

PART TITLE: {{title}}

INPUT:
{{section}}
```

Claude is given one part of a report through the `{{title}}` and `{{section}}` placeholders and is told to return a single thing, `section_markdown`. That value is markdown, and it begins with the same heading as the input part. Because the instruction says "only", nothing else is requested, so the developer should expect the rewritten part under its original heading, without an accompanying commentary.